**Doing work at each page boundary when listing batches in Java**

Logging progress after every page of message batches requires knowing where the pages end, whereas `autoPager()` goes item by item across all of them. The Anthropic Java SDK supports a page-at-a-time loop over Claude API results for this case. Process the current entries, exit when no page remains, and otherwise reassign the variable, using `items()`, `hasNextPage()` and `nextPage()`:

```java
import com.anthropic.models.messages.batches.BatchListPage;
import com.anthropic.models.messages.batches.MessageBatch;

BatchListPage page = client.messages().batches().list();
while (true) {
    for (MessageBatch batch : page.items()) {
        System.out.println(batch);
    }
    System.out.println("Finished a page");

    if (!page.hasNextPage()) {
        break;
    }
    page = page.nextPage();
}
```